**Schema-shaped replies across cloud providers**

Whether Claude Models on Google Cloud are Anthropic managed or Google managed, a plain JSON schema can govern the shape of Claude's reply, and support is stable in both arrangements. The status is identical on Amazon Bedrock, bedrock-runtime included, on Claude Platform on AWS, on Microsoft Foundry and on the Claude API. The feature available in all of these places is structured outputs with a raw JSON schema.